**The MCP `icons` property**

`icons` is a general field in the Model Context Protocol (MCP) specification, revision 2026-07-28. It gives servers a standardized way to expose visual identifiers for their resources, tools, prompts and implementations. In a user interface, these icons supply visual context and make the functionality a server offers easier to discover.